Before demo day, the founder of a wine-cellar inventory app asks his designer to try the new Claude-account login. It fails for her: she sees a notice that the app is in testing, and the app receives `access_denied` when she returns to it.

Every new Sign in with Claude (beta) OAuth app begins in testing, and only its test users can sign in until it is published. The founder counts as one automatically because he created the app. Colleagues don't, so each must be listed.

In the Claude Console, he opens the app's **Settings** tab, finds **Test users**, types her Claude account email address, clicks **Add**, and then clicks **Save changes**. The address must match her account's address exactly, although letter case is ignored, and `name+test@example.com` counts as different from `name@example.com`. The list has room for 10 people.